**Turning an existing project into an Apify Actor**

An existing codebase can be converted into an Actor, Apify's term for a serverless cloud program, by one of three routes. A Python project uses an async context manager. For JavaScript or TypeScript, the conversion goes through the SDK with `Actor.init/exit`. A project in any language can take a CLI wrapper. The skill that performs these conversions in the Apify plugin for Claude is `apify-actorization`.